The `zoom-meeting-sdk-electron` skill belongs to the partner-built Zoom plugin in Anthropic's knowledge-work-plugins GitHub repository, where its file is `partner-built/zoom-plugin/skills/meeting-sdk/electron/SKILL.md`. It is meant for building Electron desktop apps that embed Zoom meetings through the Electron wrapper of the Zoom Meeting SDK. Its stated coverage is the Node addon wrapper, JWT auth, the flows for joining and starting a meeting, settings controllers, and raw data integration.